Suppose you deleted a compromised Claude Enterprise MCP tunnel's Secrets on Helm, and `kubectl -n mcp-tunnel get pods,secrets` still shows pods from a setup Job that failed. One command removes the Job together with its related objects, matched by the name `mcp-tunnel-setup`:

```bash
kubectl delete job,sa,role,rolebinding,netpol -n mcp-tunnel \
  --field-selector metadata.name=mcp-tunnel-setup
```

On Argo CD an object can survive that deletion. In that case, open it (with `kubectl edit`, for example) and remove the finalizer `argocd.argoproj.io/hook-finalizer`.